**Listing subagents with `client.beta.agents.create` (Python)**

`client.beta.agents.create` in the Python SDK accepts a `multiagent` argument whose `subagents.predefined_agents` list names the agents to delegate to in Claude Managed Agents (beta). Here `reviewer_agent` and `test_writer_agent` were created earlier:

```python
lead_agent = client.beta.agents.create(
    name="Engineering Lead",
    model="claude-opus-5-6",
    system="You coordinate engineering work. Delegate code review to the reviewer agent and test writing to the test agent.",
    tools=[{"type": "agent_toolset_20260401"}],
    multiagent={
        "type": "multiagent_20261001",
        "subagents": {
            "type": "enabled",
            "predefined_agents": [
                {"type": "agent", "id": reviewer_agent.id},
                {"type": "agent", "id": test_writer_agent.id},
            ],
        },
    },
)
```

Inline (unsaved) agents and dynamic workflows remain enabled by default for this agent. Amazon Bedrock does not offer `multiagent_20261001`.